# Worked example: reading one Claude Code request at an LLM gateway

A gateway at a custom base URL has `CLAUDE_CODE_GATEWAY_HINT_HEADERS=1` set for developers on Claude Code v2.1.283 or later. It logs these headers, with IDs shown as placeholders:

```
x-claude-code-session-id: <session-id>
x-claude-code-agent-id: <agent-b>
x-claude-code-parent-agent-id: <agent-a>
x-claude-code-agent-type: Explore
x-claude-code-prompt-id: <uuid>
x-claude-code-prev-tool-durations: Bash=742;Read=9
```

The session ID uniquely identifies the session, so this row joins that session's other requests without the body being opened.

An agent ID appears only when an agent spawned inside the session made the request, so this one came from a subagent. Combined with the session ID, it assigns the cost to `<agent-b>` rather than to a parallel agent. The parent ID, present only for nested agents, shows that `<agent-a>` spawned it.

`Explore` is a built-in agent type, like `Plan` or `general-purpose`. Other possible values are `custom` (user-defined), `teammate` (an agent team member in the lead's process), and `fork`. A name the user chose is never sent. The type also marks this as the subagent's own turn, because its compaction and side requests have an agent ID but no type.

The prompt ID, a random UUID, ties this subagent turn to the user prompt that started it. Other requests serving that prompt share it, and unattributed requests omit it.

The durations show that the request carries two tool results: Bash ran 742 ms and Read 9 ms, listed in collection order. Names are percent-decoded after splitting on `;` and `=`, and the list stops at 32 entries and 4 KB.

The gateway can use all these `x-claude-code-*` headers, and the gateway credential, for routing, attribution, and tracing without forwarding them.